A dentist wants to sue over an online post falsely accusing him of harming patients, and his lawyer has never handled such a case in this state. She wonders what local rules could trip her up. The defamation template in the claim-chart skill of Anthropic's litigation-legal plugin carries a jurisdiction caveat with three warnings. First, per se / per quod distinctions vary from one jurisdiction to another. Second, some states require a retraction demand as a precondition. Third, anti-SLAPP statutes in many states change the burden at an early stage.

The template is a baseline and not the controlling law. The skill's instructions call for confirming with the user: "Does your jurisdiction's pattern instruction add, drop, or reword any of these?" Any jurisdiction-specific modifications, along with the instruction or statute consulted, are recorded on the chart's `_elements` sheet.